**What to send once an agent has stopped reporting**

After several tool-calling steps pass with no note from Claude Sonnet 5.6 or Claude Fable 5.2, an application on the Claude API needs a way to ask for one mid-run. The wanted note is a progress update, the beta feature's brief `thinking`-block summary that comes before a tool call. Anthropic's example "Reminding a quiet agent to send progress updates" covers this case, and the request it sends to Claude is a turn-scoped system message.